An investigative reporter has thousands of news clippings and wants to trace who is connected to whom through chains of companies. The same person appears under several name variants, and his script that compares spellings merges the wrong people.

What he wants is a knowledge graph, a network of entities and their relations. The Claude Cookbooks guide "Knowledge Graph Construction with Claude", in the `capabilities` directory of anthropics/claude-cookbooks, builds one from unstructured text end-to-end. Its stages are named entity recognition (finding the named things), relation extraction (finding their links), entity resolution (deciding which mentions are the same thing), and multi-hop querying (following several links in a row).

The guide uses structured outputs for schema-validated extraction, so that extracted data is checked against a defined shape. For duplicates, it uses Claude-driven deduplication in place of string-similarity heuristics such as his spelling comparison.